**Q: Java SDK, Claude batches: `.params(...)` rejects my `MessageCreateParams` object. Why?**

For the Message Batches API, `BatchCreateParams.Request.Builder.params(...)` takes only a `BatchCreateParams.Request.Params`. A `MessageCreateParams` is a different type and can't be passed there. Rebuilding is mostly a matter of changing the class name, because the `Request.Params` builder has the same methods, including `.model()`, `.maxTokens()`, `.addUserMessage()` and `.addTool()`.

```java
BatchCreateParams.Request.builder()
    .customId("request-1")
    .params(BatchCreateParams.Request.Params.builder()
        .model("claude-opus-5-6")
        .maxTokens(16000L)
        .addUserMessage("Summarize climate change impacts")
        .build())
    .build()
```

Here the outer builder describes one entry in the batch, and the inner builder holds that entry's message parameters. Helper methods that return `MessageCreateParams` need a batch counterpart returning `BatchCreateParams.Request.Params`.